After an unclear upload failure, a deploy script may find a new version on a plugin and need to know who made it. The Claude Platform Plugins API answers this through the creator recorded on the object. Two things must hold: the creator is of the kind `api_actor`, and it carries the `api_key_id` of the key that the script uses. A previous upload with that key shows the ID to compare against. The field to inspect, on plugins and on versions alike, is `created_by`.